A capacity meter in a city council's meeting-minutes browser tells clerks how full a request is. It converts words to tokens with one fixed ratio, chosen back when the tool used an older Claude model. Since the move to Claude Opus 5.5, the meter runs optimistic.

The ratio depends on the tokenizer, the component that splits text into tokens. On the current tokenizer, introduced with Claude Opus 4.7, 1M tokens holds roughly 555k words, or 2.5M Unicode characters. Models that came before it fit about 750k words into 1M tokens. For a 200k-token span, the published estimate is roughly 150k words.

For Claude Opus 5.5's 1M-token context window, the meter should show full near 555k words. A 600k-word decade of minutes would have passed under the older figure and now needs splitting.